**A teammate told me Zoom's REST API has one flat rate limit for everybody. Is that so? We keep getting throttled and I'd like to know where to read up.**

According to the Zoom plugin's `build-zoom-rest-api-app` skill, that isn't so: it describes Zoom REST API rate limits as plan-based, meaning that they vary by plan. This skill is the REST API reference in the partner-built Zoom plugin in Anthropic's knowledge-work-plugins repository.

Start with its `concepts/rate-limiting-strategy.md` file, which covers limits by plan, retry patterns and request queuing. For people already hitting limits, the skill also points to `references/rate-limits.md` for detailed tables and to `troubleshooting/common-issues.md` for practical solutions.